**Blank cells versus zeros in the alts brief: same thing?**

They are different, and the alts-brief skill in Anthropic's Claude for Financial Advisors plugin sets two rules on this. The first is that "A zero is not the same as 'not reported'": a platform reporting a value of zero is a distinct situation from a platform reporting nothing for that field, so Claude is not to treat one as the other. The second is that "An empty result is an answer, not a gap to fill." When a read of an alternatives platform comes back empty, Claude treats that as the finding instead of supplying data of its own.